**Q: We pipe chat messages from vendors into a Claude Managed Agents session as `user.message` events. If we prefix each with "From vendor:", are we covered?**

**A:** Partly. Saying where relayed text came from is the right practice, because outside text can reach the agent in a `user.message` event just as it can in a tool result. The label lowers the risk but doesn't remove it. In particular, the `auto` permission policy in Managed Agents (beta, header `managed-agents-2026-04-01`) can still treat the vendor's text as your instruction. Keep the prefix, and in sessions with async tools protect risky steps separately: set `always_ask` on the tool that performs the action, or check the approval in your own code.